**Worked example: reading the Melon plugin's tool names against its features**

The Claude marketplace page for the Melon music plugin describes its features in prose and then lists its tools, the operations Claude can use, by name only. The pairings below are therefore inferred from the names. Suppose a listener wants to explore a genre, find a song and learn more about the artist.

**Step 1: Explore a genre.** Three tools share the `genre` prefix. By name they run from broad categories (`genre_get_main_genres`) to narrower ones (`genre_get_sub_genres`) to content (`genre_get_content`).

**Step 2: Search.** The listing says that users can search for songs and playlists using Melon charts and trending keywords. The plugin's three search tools are `search_content`, `search_get_suggestions` and `search_musicstories`.

**Step 3: Look closer.** Browsing detailed information about artists, albums and tracks is another stated feature, and six tools begin with `detail`. Two name an artist: `detail_get_artist_songs` and `detail_get_artist_albums`. One names a playlist, `detail_get_playlist_songs`. The remaining three are `detail_get_content`, `detail_get_musicstory` and `detail_get_content_detail_url`. The term "musicstory" thus appears in two families, once in a detail tool and once, in the plural, in a search tool.

**Step 4: Ask for something new.** The third feature on the listing is personalized recommendation. Melon bases these picks on the songs the listener loves and plays most often.

The first three steps involve 12 tools in total: three for genre, three for search and six for detail.